# Design Note: How an AI Course Discloses Its Own Use of AI

"AI Fluency: Framework and foundations," a Claude Academy course, asks learners to take responsibility for AI-assisted work. That competency is called Diligence, and learners practice it in three forms: Creation, Transparency, and Deployment Diligence. The course also publishes an AI diligence statement about its own development, made in the spirit of transparency that the AI Fluency Framework advocates.

**Which model was involved.** The authors collaborated extensively with Claude 3.7 from Anthropic.

**What the model did.** Claude 3.7 assisted with structural development, with resource and exercise design, and with drafting, critiquing, editing and rewriting content.

**What the people did.** The human authors made all final decisions about content and approach. They validated, edited and curated everything that was AI-generated or co-created, and they maintain responsibility for the content.

**Where the base material originated.** It came from framework documents, research notes, slide decks and lecture transcripts by Rick Dakan (Ringling College of Art and Design) and Joseph Feller (University College Cork), plus technical and practical content from Maggie Vo and Drew Bent of Anthropic. Dakan and Feller are the professors who developed the framework in 2023-2024, out of research on how tools like Claude were changing creative and business processes. Anthropic then joined them as a partner to turn it into this course.

**Ownership and support.** Copyright (2025) is held by Rick Dakan, Joseph Feller, and Anthropic, and the release license is CC BY-NC-SA 4.0. Partial support came from the Higher Education Authority, Ireland, through the National Forum for the Enhancement of Teaching and Learning.